**Does a `restriction` cut a user off completely?**

*One of our Claude API user profiles shows a `restriction`. I told support that the user is fully locked out and can do nothing. Was that right?*

Not necessarily. In the beta user profile's `enforcement_actions` array, `restriction` means Anthropic has limited how it serves the end user until the action is resolved, and the end user may still be served in part. The action's `id` (`enac_...`) stays stable while it is open.

Read the `action` field for the next step. `verify` means the end user can clear the restriction now by passing an identity check. `null` means nothing they can do now clears it, which includes the period while Anthropic reviews an identity check they submitted. The array is absent under the `user-profiles-2026-09-04` and earlier beta headers.